The reference panel on the Binder Gauntlet back-tests page matches only some items of Part B ("developability profile") of the `binder-gauntlet` skill. Covered are B1, liabilities with exposure and interface membership; B2, charge; B3, hydrophobic surface by face; the heuristic half of B4; and the A280 (absorbance at 280 nm) and host notes of B8. Items B5–B7 and B9 are absent because they need tools that the page does not assume the user has.